A harvest-forecasting service for vineyards keeps a Python script that prints its Claude rate limits before each season. The author assumed a limits report is short enough to arrive whole, so the script treats one response as complete.

On Claude Platform, that assumption is unsafe. The Admin API, which manages an Anthropic organization, has two rate-limit lists: `rate_limits` for the organization and `workspaces.rate_limits` for one workspace. Both have supported pagination since launch, so a single response may hold only part of the entries. Page them as you would members or invites. In Python SDK releases from August 26, 2026 on, looping over the returned iterator fetches further pages automatically:

```python
for entry in client.beta.organization.rate_limits.list():
    print(entry)

for entry in client.beta.organization.workspaces.rate_limits.list("wrkspc_..."):
    print(entry)
```

The organization list also accepts optional `model` and `group_type` filters.